Volunteers at a small nonprofit draft grant proposals with a Node.js script that calls Claude. They like watching the words appear, but the script also needs the complete reply at the end. The author's workaround is to append every fragment to a string variable and treat that as the result.

The streaming helper in the Anthropic TypeScript SDK does both jobs. `anthropic.messages.stream()` accepts event handlers and accumulates the message as it arrives. Chaining `.on("text", ...)` runs a callback with the text as it comes in, and awaiting `stream.finalMessage()` returns the whole message.

```typescript
const anthropic = new Anthropic();

const stream = anthropic.messages
  .stream({
    model: "claude-opus-5-6",
    max_tokens: 1024,
    messages: [{ role: "user", content: "Draft an opening for our grant proposal." }]
  })
  .on("text", (text) => {
    console.log(text);
  });

const message = await stream.finalMessage();
console.log(message);
```

A program that never needs the assembled message can save memory with `client.messages.create({ ..., stream: true })`.